**Glossary: the four roles in Claude multimodel designs**

Four role names come up when an application on Claude Platform uses more than one Claude model. They form two pairs, and each pair is one of the two common multimodel patterns.

**Executor.** The model that carries out the task. When it reaches a decision that is hard, it escalates that decision. A model working through a queue of bug reports, which stops to ask for help on an ambiguous one, is acting as an executor.

**Advisor.** The model that receives those escalated decisions. The word appears together with *executor*, and the thing that travels between the two is a difficult judgment.

**Orchestrator.** The model that delegates. It hands off bulk work, meaning the high-volume part of a job, such as summarizing each of several hundred meeting transcripts.

**Worker.** A lower-cost model that takes on the bulk work that an orchestrator has delegated.

| Pattern | Who hands off | What is handed off | Who receives it |
| --- | --- | --- | --- |
| Executor and advisor | Executor | Hard decisions | Advisor |
| Orchestrator and workers | Orchestrator | Bulk work | Lower-cost workers |

To tell the patterns apart, look at the content of the handoff. If a model passes along the choice that it finds difficult, the design is executor-advisor. If a model passes along the large volume of work, the design is orchestrator-worker.